**Where does Claude Desktop run its programs on an SSH host? Our home directories are mounted `noexec`, so I'm worried.**

By default, an SSH remote session runs two programs, Claude Desktop's remote server and Claude Code, out of each SSH user's home directory. A `noexec` mount prevents that, so the default won't work on your hosts.

The alternative is to preinstall both programs on the host, which is supported on Linux only. Choose it when hosts don't run programs from home directories, as with a `noexec` mount or an application allowlist, or when your policy has root install programs. The `sshHostProgramsPreinstalled` key tells Claude Desktop to use the preinstalled copies. Home directories must stay writable either way.